In a restaurant reservation bot, one Java class serves as a tool that Claude can call to book a table. Its parameter list looks wrong in two ways. A public retry counter that only the application uses shows up as a parameter, while the private party-size field is missing. The developer is considering a second class that copies only the wanted fields.

The Anthropic Java SDK generates the JSON schema for a tool's parameters from the class passed to `addTool()` on the beta `MessageCreateParams` builder, and two annotations adjust what it contains. `@JsonIgnore` excludes a `public` field or getter method from the schema. `@JsonProperty` works in the opposite direction and includes a non-`public` field or getter method.

```java
static class BookTable {
    public String date;

    @JsonIgnore
    public int retryCount;

    @JsonProperty
    private int partySize;
}
```

The generated schema now lists `date` and `partySize` and leaves out `retryCount`.